`auto` is a permission policy in Claude Managed Agents that leaves the decision on each tool call to the server:

```json
{"type":"auto"}
```

The server looks at the tool, its input and the session so far, and then does one of three things. It runs the call, it denies the call, or it pauses for approval exactly like the `always_ask` policy. On a denial the agent receives an error tool result, and the client cannot override it. `auto` is not a human checkpoint: a call the server judges safe runs before anyone sees it. Any tool that a person must review needs `always_ask`.